**I'm writing a thin HTTP client for Claude Managed Agents. I assumed the API key header plus a JSON content type would cover it. Is anything missing?**

Two headers are missing. A raw HTTP request to the Managed Agents API carries four in total:

```
Content-Type: application/json
x-api-key: $ANTHROPIC_API_KEY
anthropic-version: 2026-10-21
anthropic-beta: managed-agents-2026-04-01
```

You already have the first two, with your key as the value of `x-api-key`. Add `anthropic-version`, set to `2026-10-21`, and `anthropic-beta`, set to `managed-agents-2026-04-01`, which names the Managed Agents beta. The two dates differ, so take care not to copy one into the other's header. The same four headers accompany the calls that create environments, agents and sessions, which makes them good defaults for your client.